**Anything in the Sonnet 5.6 move that's particular to Amazon Bedrock?**

Two of the breaking changes in Claude Sonnet 5.6 have a Bedrock-specific side.

One concerns computer use. On Bedrock, Claude Sonnet 5.5 accepts the `computer_20251124` tool. Claude Sonnet 5.6 returns a 400 error for it, so move to the `computer_toolset_20260801` toolset and update your agent loop.

The other concerns schemas. With structured outputs or strict tool use, Claude Sonnet 5.6 can flag the rare response that doesn't match the schema with the stop reason `schema_enforcement_failed`. Bedrock returns an error for that case instead, so code that looks only at the stop reason won't see the mismatch there.

Check Bedrock's model ID and setup for Claude Sonnet 5.6 before you update any code.